"Let's try our own key for a week and back it out if anything breaks." The suggestion comes from a developer on a film studio's internal script-breakdown tool, which runs on Claude Platform on AWS.

There is no backing out. For a workspace with Enterprise Frontier Safeguards (EFS, in beta), attaching a customer-managed key, meaning a key that the company creates in AWS KMS, is permanent. A key also turns off some features. The team should read the limitations of customer-managed keys and check what changes with a key before saving.

If they go ahead, the key must already be created and registered with Anthropic, since only then can it be selected. On the workspace's Data retention page in the Claude Console, they select it under **Encryption key** and save at the last step. The key is optional, and without it the workspace uses an Anthropic-managed key.